The kind of item, a short form of the sender's name, and the year and month are the three parts of a folder name for incoming correspondence in Anthropic's Litigation Counsel Plugin (litigation-legal, in anthropics/claude-for-legal on GitHub). In the README's illustrative examples, a preservation letter received takes the prefix `preservation`, a regulator inquiry takes `regulator`, a third-party subpoena takes `subpoena`, and a demand letter received takes `demand-rec`, as in `demand-rec-acme-2026-04`. This name is called the slug, and the `inbound/` directory writes its convention as:

```
[type]-[sender-short]-[yyyy-mm]
```